An owner using Anthropic's Small Business plugin can work on leads with no tools connected. Web research combined with a customer CSV is the fallback for finding leads with `lead-finder`, whose connected path opens with either Apollo or Clay and can add HubSpot. A lead list that is pasted or uploaded is the fallback for `lead-triage`, whose connected path depends on HubSpot and can also draw on Apollo, Clay, Calendar, and Gmail or Microsoft 365. These requirements appear in the connector map read by the plugin's router skill, `smb-router`.